Zapier's connector for Claude provides four trigger tools and three run tools. A trigger is what starts an automation, such as a Shopify order. The trigger tools named in the marketplace listing are:

```
search_triggers
get_trigger_fields
get_trigger_field_choices
get_trigger_run
```

The run tools are:

```
list_workflow_runs
check_workflow_run
get_run_output
```

The listing gives these tools by name only.